Smart reports, the Claude Enterprise feature that surfaces what a team gets done with Claude and what it costs, also answer custom questions about model usage and cost. Admins can save their questions and their custom insights as templates, then reuse those templates in future reports. Anthropic described both abilities in an article dated October 28, 2026.